An `Async*` client class, such as `AsyncAnthropic`, is one of two signals that a `.with_raw_response` result needs awaited body reads in the `anthropic` Python SDK 1.x. The other signal is an `await` on the `.with_raw_response...(...)` call itself. The enclosing function alone does not settle the question.

```python
raw = await client.messages.with_raw_response.create(...)  # awaited call: async
message = await raw.parse()
```

Edits during the upgrade from 0.x belong only on values that demonstrably come from a `.with_raw_response.` call, traced through variables, return values and fixtures. Unrelated objects keep their `.parse()` and `.text` as written, and no expression gets a second `await`.